A failed joint confirm has a fixed outcome in an eval-driven Claude cost-reduction search: the team honestly reports the best gated configuration, meaning the best one that did satisfy its gates. The joint confirm is the concluding eval run of the search, and missing its gates does not reopen the exploration. In particular, the data that the confirm run produced must not become the basis for re-searching. This is the failure branch of the overall stopping rule; the other branch ships the configuration when the gates are passed.